**A rewritten prompt is ready, but two turns still carry thinking**

Your `claude-opus-5-6` conversation has a compaction block followed by two turns with thinking, and you want to deploy a new system prompt. Sending it now will not get the block rejected, since the Claude API tolerates a different `system`, `tools`, or model with on-demand compaction support. The thinking in those two turns, however, can become invalid. To avoid that, order the steps: first summarize the entire conversation so that zero turns are retained, and change the parameter on the following request. Both steps fall under compaction with preserved thinking (beta header `compact-2026-09-04`).